**Q: A logged-in user asks my MCP server to watch a Slack channel for events. They're authenticated, so is that enough to accept the subscription?**

Authentication alone isn't enough. Under SEP-3415 (the MCP Events extension, created 2026-10-05), when the caller is authenticated, the server MUST verify at subscribe time that the principal, meaning the authenticated identity behind the request, has permission to subscribe to the requested event type with the given arguments. The arguments are part of the check. For your Slack server, that means confirming that this user has access to the particular channel they specified before you accept the subscription.